A meeting passcode is only conditionally required when an Unreal application uses the Zoom Meeting SDK. When it is needed, a developer takes it from the details of the Zoom invite or obtains it through the Meetings API. The partner-built Zoom plugin in anthropics/knowledge-work-plugins, in its environment variables reference for Unreal, stores this passcode under the name `ZOOM_MEETING_PASSWORD`.